Lena, a backend engineer, sees two Zoom Phone endpoints that both seem to return lists of saved calls, and she is unsure whether their permissions are interchangeable.

Their scopes differ. The Zoom plugin for Claude's reference `granular-scopes.md` maps endpoints to granular OAuth scopes, the permission strings each endpoint lists. "Get user's recordings" uses `phone:read:list_recordings`, offered unsuffixed, as `:admin` or as `:master`. "Get call recordings" uses `phone:read:list_call_recordings`, and it is the only endpoint in the Recordings group listed with just two forms:

```
phone:read:list_call_recordings:admin
phone:read:list_call_recordings:master
```

If Lena calls "Get user's recordings", she can choose plain `phone:read:list_recordings`. If she calls "Get call recordings", no unsuffixed scope is listed, so she needs the `:admin` or `:master` version, and she should watch for the extra word `call` in the name.